**Q: When skill-creator's analyzer compares a winning skill with a losing one, which files does it read and what differences is it looking for?**

In step 2 of its process, the Post-hoc Analyzer is told to read the winner skill's `SKILL.md` and key referenced files, then the loser skill's `SKILL.md` and key referenced files. The Post-hoc Analyzer is the agent in Anthropic's skill-creator plugin (`anthropics/claude-plugins-official`) that runs after a blind comparison has produced a winner.

With both skills read, it identifies structural differences between them in four areas:

- clarity and specificity of the instructions
- script and tool usage patterns
- example coverage
- edge case handling